A work item is the unit of queued work that a self-hosted worker claims from Anthropic's work queue in Claude Managed Agents. At claim time the SDK `EnvironmentWorker` (Python, TypeScript, Go) mounts the memory stores attached to the session. If one of those stores can't be mounted, the worker fails the work item. No error event appears on the session, which sits in the `idle` state with `requires_action` as its stop reason. The mount failure itself is recorded only in the worker's log.